How is a portfolio performing, and what could rebalancing do to its risk and return? A Claude user can look at the first question and then explore the second with a plugin from the Claude marketplace, according to that plugin's own listing. The plugin is Moneytree, which is tagged "Explore your financial data through conversation".